Catering, photography and event proposals fall to the same component as construction, facilities, logistics and field services proposals in Automations.app's plugin for Claude. The plugin, Proposal & eSign Proposals, is listed in the Claude marketplace, and the part of it that writes proposals for all seven of these lines of work is named events-and-field-services-proposals.